**Do I have to parse the JSON body just to get a unique ID for the delivery?**

*Transcripts can run to megabytes, and I'd like an ID for my log line before decoding anything.*

No, the header has it. Every request that Anthropic sends to an Inference hooks AI security server (Inference hooks are limited to Claude Enterprise organizations) includes a `webhook-id` header. Its value equals the `request_id` field in the body, and it is unique for each delivery. Read whichever is handier. In a Python `BaseHTTPRequestHandler`:

```python
delivery_id = self.headers.get("webhook-id")
```

One caveat: if the connection attempt fails and Anthropic retries, the retry carries the same `webhook-id`.